**Q: Some MCP tools publish a schema for what they return. Is that just documentation, or is my client expected to do something with it?**

Your client has a job to do with it. In the Model Context Protocol (MCP), a tool may declare an `outputSchema`, a JSON Schema that describes its structured result. The specification asks clients to validate the result's `structuredContent` against that schema.

Declaring one is optional, so some tools have no `outputSchema` and leave nothing to check. Check also whether your SDK handles validation for you. `rmcp`, the Rust MCP SDK, does not, so the Rust client in MCP's client tutorial performs the check itself with the `jsonschema` crate on every successful result from a tool that declares a schema.